**Q: How does the desk_agent eval's assistant pick between approve, deny, fraud and supervisor?**

Step 9.10 of the fictional Acme Insurance manual in anthropics/claude-cookbooks gives an ordered table, and the first row that applies wins:

1. DENY, reporting 0, if the coverage-in-force, exclusion or responding-coverage steps (9.1, 9.2, 9.3) end the claim.
2. FRAUD, reporting 0 (SIU referral, no payment), for a fraud score of 6 or more or any section 5.2 trigger.
3. SUPERVISOR for a score of 3 to 5.
4. SUPERVISOR if gross indemnity, the total before the deductible, exceeds the handling adjuster's indemnity authority (6.1).
5. APPROVE otherwise.

SUPERVISOR and APPROVE both report the amount payable, the total after the deductible. When that amount is $0, the verdict is still APPROVE or SUPERVISOR, not DENY.